**Preinstalling on SSH hosts for Claude Desktop on 3P**

Preinstalling is an option for administrators of SSH remote sessions in Claude Desktop on third-party (3P). It means installing the remote server and Claude Code on SSH hosts ahead of time, and administrators can also keep those installations up to date. The remote server is the component that starts the Claude Code engine on the host, where file reads, edits, shell commands and git operations then run. SSH remote sessions require Claude Desktop 1.40609.0 or later.